Anthropic's coding-workload prompt for Haiku executors sets a minimum call count for the beta advisor tool, which lets the model doing a task (such as Claude Haiku 4.5) consult a stronger one:

```text
On tasks longer than a few steps, call advisor at least once before committing to an approach and once before declaring done. On short reactive tasks where the next action is dictated by tool output you just read, you don't need to keep calling -- the advisor adds most of its value on the first call, before the approach crystallizes.
```

Longer tasks thus get at least two consults, while short reactive tasks are excused from repeats.